`image-build/with-repositories.sh`, a script in the release archive of the self-hosted Claude Managed Agents server, clones one session's repositories. A custom sandbox image installs it at `/usr/local/bin/cma-with-repositories`, marks it executable, and runs it before the worker starts. With the archive as the build context, a Dockerfile can install it like this:

```dockerfile
COPY image-build/with-repositories.sh /usr/local/bin/cma-with-repositories
RUN chmod +x /usr/local/bin/cma-with-repositories
```

If a worker starts without this wrapper, the session proceeds with no repository, and your client is not sent an error.